`ArchiveAgent` (`POST /v1/agents/{agent_id}/archive`, or `client.beta.agents.archive` in the Python and TypeScript SDKs) permanently retires an agent, the saved configuration that Managed Agents sessions run from. After the call the agent is read-only and new sessions cannot reference it, although sessions that already exist continue. The Managed Agents beta API has no unarchive operation, so archived is the agent's terminal state.